A city bus operator's analysis agent asks a timetable service for a full month of stop arrivals, and the reply can be enormous. The developer is about to write a proxy that chops long replies before they reach the model. Claude Managed Agents (beta) already handles this for tools served by a Model Context Protocol (MCP) server. Any MCP tool output longer than 100,000 characters, about 25,000 tokens, is written to a file in the session's sandbox automatically.

The agent's model, for example `claude-opus-5-6`, is given a truncated preview together with the path of that file, and it can read the full content from there. A proxy that cut the reply would discard arrival records, whereas the sandbox file holds the whole output.